**Minimum prefix length for Claude API prompt caching**

The minimum prefix length is the shortest text that Claude API prompt caching will cache, and each model has its own. It is 512 tokens on Claude Opus 5.5 and as many as 4,096 tokens on some older models. The prefix is the request text from the start through the block marked with `cache_control`. If it falls short of the minimum, Claude answers the request as usual without caching, and both `cache_creation_input_tokens` and `cache_read_input_tokens` in the response's `usage` field are 0.